An operations administrator, Farah, is writing a shell script that checks on an agent's memory container in her company's AWS account. She has the container's ID and knows her AWS region, but she needs the full address to call.

For Claude Managed Agents on Amazon Bedrock, the container is a memory store, and the beta Retrieve a Memory Store endpoint looks it up. The documented example builds the address from a regional host, `https://bedrock.$AWS_REGION.amazonaws.com`, followed by the path `/anthropic/v1/memory_stores/$MEMORY_STORE_ID`:

```
https://bedrock.$AWS_REGION.amazonaws.com/anthropic/v1/memory_stores/$MEMORY_STORE_ID
```

Farah sets `AWS_REGION` to her region and `MEMORY_STORE_ID` to the ID that starts with `memstore_`. In the example, the same region variable also appears in the signing option `--aws-sigv4 "aws:amz:$AWS_REGION:bedrock"`, so one setting in her script serves both places.